**Keeping the highest effort level across Claude Code sessions**

Someone who selects `max` reasoning effort in a Claude Code session will find that the choice doesn't carry over to the next session. That differs from `low`, `medium`, `high` and `xhigh`, which pressing `Enter` in the `/effort` slider saves as a default in an interactive session on your machine. For `max` to persist, it has to come from your environment, through the variable `CLAUDE_CODE_EFFORT_LEVEL`:

```bash
export CLAUDE_CODE_EFFORT_LEVEL=max
```